A contracts attorney answers setup questions from memory and then uploads her company's standard customer agreement on data handling. She suspects the paper and her recollection don't fully match, and she wants to know whether the mismatch will be noticed.

The cold-start-interview skill of Anthropic's privacy-legal plugin (claude-for-legal repository) is written to look for exactly that. It tells Claude to map every term of the company's data processing agreement (DPA) template to the user's interview answers and to raise the deltas, meaning the places where the two differ. The skill gives this example: "you said 72-hour breach notification but your template says 'without undue delay' — which is the real position?"

She then says which position is real. The answer matters because the team's DPA positions feed `/dpa-review`, which redlines every inbound DPA against its standards, fallbacks and never-accepts, and wrong positions produce wrong redlines every time.